Group configuration in the Zoom Users API is read with GET and updated with PATCH at three paths, according to the partner-built Zoom plugin in Anthropic's knowledge-work-plugins repository. The first path holds a group's settings, the second its locked settings and the third its webinar registration settings. All three are under the Groups tag.

```
GET, PATCH  /groups/{groupId}/settings
GET, PATCH  /groups/{groupId}/lock_settings
GET, PATCH  /groups/{groupId}/settings/registration
```